**When I write instructions for the agent in Claude Managed Agents, what path should I tell it to open for this resource?**

```python
{"type": "file", "file_id": file.id, "mount_path": "/data.csv"}
```

Tell it `/mnt/session/uploads/data.csv`. The leading slash makes `/data.csv` look like a location at the root of the sandbox filesystem, but a `mount_path` is rooted under the session's uploads directory. The file therefore lands at `/mnt/session/uploads/data.csv`, and that is where the agent reads it, not at `/data.csv`.

Keep writing `mount_path` values as absolute paths that start with `/`; any parent directories are created automatically. The mounted file is a read-only copy, so the agent writes modified versions to new paths in the sandbox. This applies to Claude Managed Agents in beta (header `managed-agents-2026-04-01`).